Letta's CEO and co-founder, Charles Packer, and Browserbase growth engineer Shrey Pandya speak for the two companies building on Claude Opus 4.8, while Omeed Mariani of Applied AI represents Anthropic. These three people make up the speaker lineup of the on-demand session that Anthropic titled "Building Agents with Claude Opus 4.8: Live Demos with Letta and Browserbase."